**Q: Automatic resumption in the SDK: which knob controls cost?**

Set the SDK's limit on resuming requests. A resuming request is a follow-up call that continues a paused turn under Resumable Messages, which is in beta. The API bills each request of the turn that it serves, so when the SDK resumes automatically, the limit on those requests is your spending control.

Don't rely on `max_tokens`, `server_timeout_minutes`, or a server tool's `max_uses` for this job, because each one limits a single request. The other approach, adding up `usage` and stopping at your own limit for the turn, is for code that resumes every pause itself.